In a parallelization workflow, an application can send the same input to Claude multiple times, pairing it with a different specialized prompt each time. The input might be an image, for example. Every request focuses on just one aspect of the task, so one request could check a pictured part's suitability for metal while another evaluates polymer options. The requests run simultaneously, and their results are aggregated in a final step.